**SEP-2575 and transport consistency in MCP**

SEP-2575, "Make MCP Stateless", is a Standards Track proposal for the Model Context Protocol (MCP), created 2025-06-18 and now Final. It asks that its stateless principles be applied the same way on every transport, so that the `stdio` and `http` implementations stay in sync. The stated benefits are that developers learn the core protocol semantics once, that transport-agnostic libraries and tooling become simpler to create, and that the protocol avoids fragmenting into transports that behave in fundamentally different ways. The SEP is preserved as a historical record of the accepted design, and the current MCP specification holds the authoritative requirements.